**First week with compaction. Can you give me a recipe, in order, for proving Claude's reasoning carries past the summary?**

There are four steps, all run on one model that performs the prefix check (the comparison of returned thinking with its conversation), for example Claude Fable 5.1:

1. Turn thinking on and hold a brief conversation.
2. Compact the older turns, leaving out at least one turn that contains a thinking block. That turn is your kept turn.
3. Send the compaction block, then the kept turn, then a fresh `user` message, with `thinking.block_binding.prefix_mismatch_behavior` set to `"error"`.
4. Inspect the outcome. A 200 with empty `input_transformations` is a pass, and a 400 saying the block is bound to a different conversation is a failure.

These Claude API features are in beta and need the headers `compact-2026-09-04` and `thinking-binding-controls-2026-08-01`.